**Q: I'm new to Zoom's REST API. How fast can I call the lighter-weight endpoints, and does my plan change that?**

Your plan matters a great deal. Zoom sorts endpoints into categories, and the rate limiting guide in the Zoom plugin (in Anthropic's knowledge-work-plugins repository) gives these figures for the Light and Medium categories of the main REST API:

| Category | Free | Pro | Business+ |
|---|---|---|---|
| Light | 4/sec, 6,000/day | 30/sec | 80/sec |
| Medium | 2/sec, 2,000/day | 20/sec | 60/sec |

On a Free account, both a per-second rate and a daily cap apply to these two categories. "Business+" is the guide's label for Business, Education, Enterprise and Partners accounts. All of these limits are per-account, shared by every user and app on the account.